**Executing a tool that Claude asked for**

When Claude's reply contains a tool request, represented in Kotlin as a `ToolUseBlock`, the client forwards it to the Model Context Protocol (MCP) server for execution. First the request's input becomes a map from strings to `JsonValue`, using `_input().convert(...)`. A null result falls back to `emptyMap()`. That map and the tool's name then go to `callTool` on the MCP `Client` instance, named `mcp`. This code belongs to the example Kotlin client for protocol version 2025-11-25, which cannot reach servers limited to 2026-07-28.

```kotlin
val toolArgs = toolUse._input().convert(object : TypeReference<Map<String, JsonValue>>() {})
val result = mcp.callTool(name = toolUse.name(), arguments = toolArgs ?: emptyMap())
```